Five tools support the creation of hand-drawn style diagrams in Claude through one marketplace plugin. Three of them are called `read_me`, `create_view` and `export_to_excalidraw`, and the remaining pair is `save_checkpoint` and `read_checkpoint`. Anyone who meets these tool names together is looking at the tool set of the official Excalidraw MCP app, which appears in the Claude marketplace as Excalidraw.